**Claude kicked off a long shell command in the background of my Code session in Claude Desktop, and I'm just sitting here wondering what it's doing. Can I watch the output as it goes?**

You can. Claude Desktop v1.12603.1, released 2026-06-11, made the Bash rows in the Background tasks panel expandable: open a row and it shows that command's output. While the command is still running, you get a live tail, so new lines appear as they are produced. That release also added a running-tasks button to the Code activity indicator. Clicking it opens the Tasks panel, which gives you a quick way to reach what's in progress.